**Q: I've got Claude Code open in one terminal and my new MCP server written. What order do I do things in to hook them up, and is there a separate "connect" step at the end?**

There are three steps. First, stop any Claude Code session that is running, including the one in your terminal. Second, run `claude mcp add` with a server name and the command that starts your MCP (Model Context Protocol) server:

```bash
claude mcp add documents uv run main.py
```

Third, restart Claude Code. You don't need a manual connect step, because Claude Code connects to the newly added server automatically when it starts again. From then on, Claude can use the tools that the server provides.